# Worked example: a timeout and a read-only credential in a Claude Tag Bundle

An administrator is maintaining a Claude Tag Bundle, which holds credentials for the sessions that use it. She works through Anthropic's beta organization API and meets two situations.

**The create request times out.** She calls Create Bundle Credential:

```
POST /v1/organizations/claude_tag/bundles/{bundle_id}/credentials
```

No answer arrives before the timeout, so she cannot tell whether the credential was saved. The API allows this request to be sent again after a timeout or after a 5xx error, so she repeats it. The second attempt returns 409, the status that a repeated request gets when the credential was stored.

To see the result, she calls List Bundle Credentials:

```
GET /v1/organizations/claude_tag/bundles/{bundle_id}/credentials
```

The list is sorted by `created_at` from newest to oldest, so she looks for her recent addition at the start. The listing does not show the secret that she supplied, because this endpoint returns no secrets.

**An older credential needs a change.** She next wants to edit a credential that was already in the Bundle. Before preparing an update, she checks its `read_only` field and finds that it is true. A credential whose `read_only` is true is changed in claude.ai, so she makes the edit there.